Marcus, a platform engineer, already uses hooks in Claude Code. When a colleague mentions a newer way to customize the tool, he asks why Anthropic would build a second mechanism.

The newer mechanism is mods, small TypeScript functions that change how Claude Code works, announced on October 1, 2026. Anthropic said developers had asked for more control over Claude Code without having to wait for Anthropic to ship a feature. Hooks gave users some of that control, according to Anthropic, but they have three limits: hooks can't rewrite events, draw new UI, or replace features. Mods can do all three.

If Marcus wants to swap out a feature or add something to the screen, a mod is the tool for it. Anthropic also shared the design for mods on GitHub before launch to collect feedback from developers.